A brewery's operations lead, Nkechi, asks whether showing Claude a few already-read thermometer photos will make it read new ones properly, and whether she can promise that result to the owner. The technique is few-shot prompting with images in the Claude Messages API: example photos go in `user` turns, each followed by an `assistant` turn with the correct reading, and the new photo comes last.

It can teach Claude how to read a visual input. In the Claude Cookbook notebook on vision best practices (May 8, 2024), with the model set to `claude-opus-5-5`, two example speedometer photos corrected a reading from 140 kilometers/hour to 140 miles per hour. The same notebook warns that few-shot prompting with images doesn't always work, though it is worth trying on a given use case. Nkechi should run the trial on her own thermometer photos and check the answers before making a promise.